**Q: Which Revnu tools have to do with the review queue? I'm curious what Claude has available there.**

The Revnu connector, which lets Claude delegate go-to-market work to the Revnu AI growth agent, lists eight review tools among its 24:

- `review_answer`
- `review_dismiss`
- `review_get`
- `review_list`
- `review_request_changes`
- `review_search`
- `review_send`
- `review_snooze`

The review queue is where anything to publish, post, launch or send goes. According to Revnu's Claude marketplace listing, Claude can see what is waiting for the user's review, while the user approves each item themselves in the Revnu app inside Claude.